A grocery delivery service manages its AWS resources in Terraform, including the Amazon S3 bucket that its Claude Platform workspaces no longer use. The delete of the storage destination has finished. The engineer now wants Anthropic's access gone and the stored data kept.

For customer-owned storage with Enterprise Frontier Safeguards (EFS), in beta, the way to do that is to remove only the bucket's IAM roles and their policies. The removal command is in the header of the bucket's Terraform file. He runs it in the folder that holds that file, with the region and values used at setup.

Warnings about `-target` are expected. Before typing `yes`, he checks that every resource in the plan is one of these types:

```
aws_iam_role
aws_iam_role_policy
```

He also tells his teammates that a later apply creates the roles again.